Because the rest of its configuration is YAML, a solar-panel monitoring startup plans to have a new audit script read session events from Claude in YAML too. The build machines reinstall the latest Anthropic CLI (`ant`) from time to time, so the version is not fixed.

That plan depends on an output shape that moves. In `ant` 2.17.0, the `yaml` form of lists and streams changes to one YAML list, so the script would see different structures on either side of that release. For scripts that read lists or streams, the format to request is `jsonl` (JSON Lines), not `yaml`:

```sh
ant beta:sessions:events list --session-id session_01... --format jsonl > events.jsonl
```

Sessions are a beta resource; the `beta:` prefix makes `ant` send the matching `anthropic-beta` header.